**CLAUDE.md and skills: when each one loads**

CLAUDE.md is the Claude Code file for always-on project instructions, and it loads into every conversation without exception. Skills, which carry task-specific expertise, behave differently because they load on demand. A skill's instructions join the conversation only when Claude matches the user's request to that skill, and until that match happens they are not part of the context.